A contractor building a desktop tutoring app in Electron wants students to join Zoom lessons from inside the app, and she is unsure which side should handle proving the app's identity to Zoom. The partner-built Zoom plugin in Anthropic's knowledge-work-plugins GitHub repository answers this with its Authentication Pattern example for the Zoom Meeting SDK on Electron. The work is divided between two parts. A backend generates the Meeting SDK JWT, a short-lived signed token, and returns it to the Electron client. The Electron app then initializes the SDK and hands that token to the SDK's auth module to authenticate. One of the pattern's guardrails fits this division: the SDK secret and the signing logic must not be persisted in the Electron bundle, so the token is produced on the backend.